**What should a daily job check on our customer-owned storage buckets in case the webhook never fired?**

Two status fields. Customer-owned storage events in the Claude API's organization webhooks beta report that a bucket failed or again passed Anthropic's daily check. To catch up, list your buckets and examine each one the daily check covers.

- **`status.healthy` is `false`:** respond as you would to a storage event. Tell your Anthropic account team at once (one time per failure), follow the steps for a bucket that stops working, and get the bucket again about a day after `status.last_checked_at`.
- **`status.last_checked_at` is older than 2 days:** report that to your Anthropic account team.

Have the job first confirm that the webhook endpoint's `state` is `enabled`.